Redacta, a plugin on the Claude marketplace, does not remove identifiers permanently. When it pseudonymises text, patient identifiers and personal data are replaced with labelled tokens, and the process is fully reversible. The mechanism for reversal is a token map, which allows the original identifiers to be restored in place of the tokens that stood in for them.